**A person at the keyboard as the approver**

Sometimes the approver is a developer at a terminal who wants to look at a paused `bash` command and decide on the spot. Claude Managed Agents (beta) supports this without a coded handler. You connect to the session, the waiting call is shown, you choose allow or deny, and the `user.tool_confirmation` event is sent for you. The command that does this is `ant beta:sessions connect`.